**A one-way path for reasoning among Claude models**

One Claude model with preserved thinking passes its reasoning to Claude Fable 5.2, Claude Mythos 5.2, Claude Opus 5.6, Claude Opus 5.5, Claude Sonnet 5.6, and Claude Sonnet 5.5, yet reads thinking blocks from none of them. That model is Claude Haiku 5.5. It also can't use blocks from Claude Opus 5 or from the other Fable and Mythos versions. When a conversation starts on Haiku 5.5, the only destinations with preserved thinking that drop its blocks are Claude Fable 5.1 and Claude Mythos 5.1.